**Running code after every turn of a tool-using agent**

Suppose a Python program must do something each time Claude responds during a multi-step tool task, such as logging a line per turn. A plain loop provides that hook: `for message in runner:` advances the agent and hands over one Claude message per turn. The `runner` here is the object that the Anthropic Python SDK's beta method `client.beta.messages.tool_runner(...)` returns. In the ticket-processing example published in the Claude Cookbook on November 24, 2025, the loop body prints token figures for each yielded message.

```python
for message in runner:
    print(message.usage.input_tokens, message.usage.output_tokens)
```